**Decision guide: what to settle before attaching a CMEK key**

With customer-managed encryption keys (CMEK), Claude protects your data under a key that you hold in your key management service (KMS). Attaching that key is permanent, so work through these questions first.

**Is this the key you want to keep?** Attachment has no undo. Once a key is attached to a workspace on Claude Platform, or added to an organization on Claude Enterprise, you cannot take it off or swap in another one. Protection applies to data written after the key takes effect.

**Is the workspace's data retention setting final?** On Claude Platform, attaching the key locks that setting. Choose the value you want before you attach.

**Do you only need fresh key material from time to time?** That need is met by rotation within the same key. You rotate in your KMS whenever your schedule calls for it, and nothing has to be done in Claude. Leave the earlier key versions enabled.

**What if you later need a different key, or no key?** The answer depends on the product:

| Product | Option |
| --- | --- |
| Claude Platform | Create a new workspace with a different key or with none, then move your traffic to it. |
| Claude Enterprise | There is no way to change keys or stop using CMEK within the organization. |

In neither product can the existing workspace or organization be pointed at a new key or returned to having no key.